At a logistics company, an internal-tools developer spends Friday afternoons clicking through claude.ai. Dispatch wants Claude to follow one set of directions in Slack, the warehouse team wants another, and finance wants Claude silent. Every request means editing one more channel by hand.

What the developer keeps editing are Claude Tag settings. They decide whether Claude is on in Slack and how it acts, including its instructions and its model. The Claude Tag API changes them from code, so Claude can be fitted to each team without opening each channel in claude.ai. The API is in beta and is limited to Claude Enterprise organizations.

With the Python SDK and an Enterprise Admin API key, silencing Claude for finance takes one call with the channel's `slch_` ID:

```python
client = anthropic.Anthropic()

channel = client.beta.organization.claude_tag.slack_channels.update(
    "slch_011CZkZmRt4vNq8sHbYw2KdX",
    settings={"enabled": False},
)
```